**Q: What do the sample messages in Anthropic's small-business plugin look like when ap-processor finds a duplicate, a missing bill or a blurry invoice?**

For a duplicate, the ap-processor skill's example is the same invoice number appearing twice: "Ferguson inv 88231 appears twice — emailed 3/2 as a PDF and again on the March statement. Same invoice number. One of them is a copy."

For goods received but never billed, the example notes that receiving ticket 2201 from Ferguson has no matching bill, which is either coming or was missed, and adds, "Worth knowing before the month closes."

For an unreadable field, the example is a photo of a Watsco invoice with the total lost to glare. It ends, "I need the total before this can be staged."